Claude Opus 5.6 and Claude Sonnet 5.6 do not gain a higher output limit from the `output-300k-2026-03-24` beta header. On either model, a Message Batches API request that asks for more than 128,000 output tokens fails, whether or not the header is present. The failure can be slow to surface, since the error might stay unseen until the batch has ended.